# Troubleshooting MCP pagination in a client

These entries apply to clients of the Model Context Protocol (MCP), specification version 2026-07-28. A cursor is the string token that a server returns in `nextCursor` and that the client sends back to get the next page of a list.

**Symptom: the list ends early and items are missing.**
Check how the loop decides to stop. A test for a "falsy" or empty value wrongly stops on `""`. An empty string is a valid cursor and MUST NOT be read as the end of results. Apart from whether a non-null value was provided, the client must not decide anything from the cursor's value.

**Symptom: the client keeps requesting after the last page.**
The end signal is the absence of the field. A client SHOULD treat a missing `nextCursor` as the end of results.

**Symptom: the client fails when the first response has no cursor.**
That response is a complete, non-paginated answer. Clients SHOULD support paginated and non-paginated flows alike, so code should not require `nextCursor` to be present.

**Symptom: a follow-up request returns error -32602.**
Code -32602 means Invalid params, and it is the error that an invalid cursor SHOULD produce. Compare the value sent with the `nextCursor` that was received.

**Symptom: requests were copied from short examples and contain only `cursor`.**
Such examples often drop the `_meta` request metadata for brevity. Every request, paginated list requests included, MUST include the required `_meta` fields. The metadata covers fields such as `io.modelcontextprotocol/protocolVersion`, `io.modelcontextprotocol/clientInfo` and `io.modelcontextprotocol/clientCapabilities`.